**Q: I've been asked to pitch a few project ideas around Zoom Contact Center, and I'm drawing a blank. Does the Zoom plugin for Claude suggest anything worth building?**

It suggests four things. The Contact Center Integration guide in the partner-built Zoom plugin labels these as high-value use cases:

- An agent notes app keyed by engagement.
- CRM integration with Smart Embed events.
- Campaign-driven routing to chat/video channels.
- A native app rejoin flow for dropped video sessions.

The "high-value" label is the guide's own assessment. The plugin is published in the GitHub repository anthropics/knowledge-work-plugins, and the guide directs readers to the `contact-center` skill's `SKILL.md` and `RUNBOOK.md` files as the next places to go.